Kenji handles growth for a skincare brand that sells through Shopify, advertises on Amazon and Pinterest, and sends email through Klaviyo. He does not want to set anything up in Claude until he knows those exact services are covered.

The Claude marketplace listing for Supermetrics Marketing Analytics names supported platforms, and all four of his appear. The named platforms are Google Ads, Facebook Ads (Meta Ads), Google Analytics, Instagram, TikTok, YouTube, LinkedIn, Shopify, Google Business Profile, Google Search Console, Amazon Ads, Microsoft Advertising (Bing), Pinterest, Snapchat, Klaviyo, HubSpot and Salesforce. These 17 are only part of the total, since the listing claims coverage of 200+ platforms. With Shopify, Amazon Ads, Pinterest and Klaviyo confirmed by name, Kenji can select "Add to Claude" on the listing.